**Q: Default model and default environment for @Claude: how are they picked across scopes?**

Each is resolved first-non-empty, according to the `config-guide` skill of the claude-tag-troubleshoot plugin. @Claude's configuration follows a chain from the channel agent scope to the workspace agent scope to the org-level agent, where agent scopes are overlays bound to a Slack channel or workspace. The first level in that chain that has a value set supplies it. Because inheritance is per-field, the two settings are worked out separately. Suppose a channel agent scope sets a default model and leaves the default environment empty. The channel uses its own model, while the environment comes from the workspace agent scope if that scope exists and sets one, and otherwise from the org-level agent.